Six categories, each paired with examples and an associated risk, form the classification scheme that one Claude skill uses to sort technical debt. The debt is labeled as belonging to code, architecture, tests, dependencies, documentation or infrastructure. Outdated libraries fall under dependency debt, for example, while manual deploys count as infrastructure debt. This scheme belongs to the `tech-debt` skill in the Engineering plugin, published in Anthropic's anthropics/knowledge-work-plugins repository on GitHub.